**Cutting latency and cost on repetitive work over long content**

An application that runs task after task against the same detailed material, such as a full book, can become faster and cheaper on the Claude API. Latency reduced by more than 2x and cost reductions reaching 90% were the figures given in a Claude Cookbook tutorial dated August 14, 2024, for prompts that took full advantage of the technique. That technique is prompt caching, which keeps prompt context stored so it can be reused.